**Who `managedMcpServers` is for**

`managedMcpServers` is a Claude Code managed setting aimed at IT and admins. Anthropic's changelog entry for it lists three account types: Team, Enterprise and API. The setting lets an organization provide the same HTTP or SSE MCP (Model Context Protocol) servers to every Claude Code user from day one.